A required number that changes nothing sounds contradictory, but it occurs in Anthropic's OpenAI SDK compatibility layer. When the chosen model is one whose native Claude API refuses the `enabled` thinking type, the layer swaps `enabled` for adaptive thinking, and `budget_tokens` must still be present even though it does nothing there. Skipping the conversion by naming the mode outright fails, because the layer answers `thinking` set to `{"type": "adaptive"}` with a 400 error.